**Beginner question: people keep recommending "simple compaction" for Claude agents. What exactly do I send?**

You send two things: a summary of the conversation so far, and the new turn. Nothing older than the summary is replayed.

It gets recommended because of preserved thinking on the Claude API, where a replayed `thinking` block is checked against the history that came before it. Keeping recent turns verbatim while cutting or replacing older ones changes that history, producing the breaks `rolling_truncation`, `tail_kept` or `compaction_summary`. Simple compaction avoids all three, since no earlier turns are carried past the summary.

It is one option among several. Server-side compaction and context editing also avoid these breaks, and the `compact-2026-09-04` beta adds on-demand compaction, behind which retained turns' thinking verifies.